After a covered company reports quarterly results, an equity research analyst may need a quick update on beats and misses, key metrics, updated estimates, and changes to the thesis. Claude can write that as a report of 3,000-5,000 words over 8-12 pages, with charts and summary tables. Aiera call transcripts, investor presentations from Daloopa or Aiera, and FactSet, CapIQ, or Daloopa fundamentals are the recommended inputs. The tool, meant for companies already under coverage, is the Earnings Analysis Skill, a waitlisted research preview for Claude for Financial Services users.